For work that spans shared business knowledge, definitions of key performance indicators (KPIs), account mapping, audience context, currencies, targets, reporting rules, privacy and analysis by AI agents, the Claude marketplace lists a plugin that bundles 12 skills devoted to business context. The plugin's name is Business Context Skills - Automations.app.